**Five beliefs about prompting Claude, checked**

*"A polite request for suggestions will be read as a request for edits."* Not dependably. Claude's latest models, including Claude 4.6 and later, are trained for precise instruction following. "Can you suggest some changes to improve this function?" will sometimes produce a list of ideas and no changed code. "Change this function to improve its performance." gets the work done.

*"Capital letters make tool use more reliable."* On Claude Opus 4.5 and Claude Opus 4.6 they can backfire. Both models are more responsive to the system prompt than their predecessors, so wording written to cure undertriggering might now cause tools or skills to fire too often. "Use this tool when..." is the calmer replacement for "CRITICAL: You MUST use this tool when...".

*"Getting past an unwarranted refusal takes a prefill."* A prefill is a partial assistant message that Claude continues, and it was once used this way. Claude 4.6 and later models are much better at appropriate refusals, and clear prompting in the `user` message should be sufficient.

*"Tools are only for taking actions."* They also replace prefill on Claude 4.6 and later models. A tool with an enum field listing the valid labels performs classification, tool calling avoids introductory text, and tools that contain context can refresh an agentic system's context.

*"Slide decks always need many rounds."* Claude 4.6 and later models, among Claude's latest, create presentations, animations and visual documents with strong instruction following, and the first result is usually usable. A prompt like this gives the best results:

```text
Create a professional presentation on [topic]. Include thoughtful design elements,
visual hierarchy, and engaging animations where appropriate.
```